Directory traversal and access to files beyond intended boundaries are things a Model Context Protocol (MCP) server might attempt once it has learned details of the client's filesystem. Such details reach servers through the Roots feature, which lists root directories or files. SEP-2577, created on 2026-04-14, deprecated Roots along with Sampling and Logging, and it counted the lower chance of this misuse as a security benefit of taking Roots out.